`/cma-server/healthz` is the path for checking a self-hosted Claude Managed Agents server from outside its Kubernetes cluster, after TLS is in place. The server itself speaks plain HTTP on port 8400, and application requests carry the server API key. Put a load balancer or ingress that terminates TLS in front of the `cma-server` Service before external clients connect, then test it:

```bash
curl -s https://<host>/cma-server/healthz
```

The response is `{"status":"ok"}`.